Nadia, a product analyst, uses Claude Code for everyday tasks. She tries a feature that a teammate showed her and is stopped by a short notice. She assumes her request was badly worded and starts rephrasing it.

The notice reads:

```
Artifacts need a claude.ai login
```

Claude Code lists this as an authentication error, so the thing to examine is how Nadia is signed in. The message states the requirement directly: Artifacts require a claude.ai login. To use Artifacts in Claude Code, she needs to be signed in with a claude.ai account. If her organization uses an Enterprise Admin Console sign-in, she should keep in mind that logging in to another account with `/login` replaces that sign-in.